The server that hands out settings to a hospital supplier's Claude Desktop installs is protected by a service account, and the platform team rotates that account's token. Their old approach was to write `user:password@` into `bootstrapUrl`, which the app has rejected since 1.32352.0.

For third-party (3P) deployments, Claude Desktop v1.32885.1 (2026-08-18) added two settings that authenticate this bootstrap configuration fetch with a service-account credential:

- `bootstrapHeaders` is a set of static headers sent on every fetch.
- `bootstrapHeadersHelper` is the absolute path of an executable that prints headers as JSON.

The helper suits this team because it is meant for a rotating token. If they set both keys, the helper's output is merged over the static headers. Header values are masked in diagnostics. Both keys are accepted only from device management or a local configuration file, so the team delivers them through one of those two routes.